**Structure and verification calls in the feasibility prompt**

The feasibility prompt (00) in Anthropic's Claude Code Migration Kit defines its first two calls as follows. "Structure-preserving or redesign?" asks whether the repo's architecture translates one-to-one into idiomatic `[target language]` or whether the move demands restructuring. "What does verification cost?" has Claude time the current build and typecheck as the baseline, then state the scaling assumption behind its estimate for the target language. Both calls close with a committed line naming the files that forced them.